**Skip the lookup table from budgets to effort**

During a migration to adaptive thinking on the Claude API, an engineer might draft a mapping in which small `budget_tokens` values become a low effort and large ones become `"high"`. That shortcut is the wrong method, since an extended thinking budget should not be converted into a level. The better procedure is to look up the level recommended for the model being called, such as Claude Opus 4.6, run the application's own evaluations at different levels, and compare the outcomes. The level those tests support becomes the value of `output_config.effort`.